Tomás administers the data platform at a hotel group. He has set up Dremio so that each regional manager sees only the booking rows for their own region. Now a colleague wants to connect an AI agent, and Tomás wonders whether it would bypass those rules.

The Dremio Cloud listing in the Claude marketplace addresses this. According to the listing, agents using Dremio's Model Context Protocol (MCP) server "interact with data exactly as users do in Dremio." It names three things the agents respect: fine-grained access controls, row- and column-level security, and shared business definitions. Row-level security limits which records are visible, and column-level security limits which fields are. Dremio says the result is that AI agents see only what they are authorized to see, so by Dremio's account row rules like the ones Tomás built are respected.